A division president emails the company's employment counsel: "Just forward me the short write-up on the warehouse inquiry, and copy HR." The write-up is only a page long, so the request looks harmless.

Counsel produced it with the employment-legal plugin from Anthropic's claude-for-legal repository, whose internal-investigation skill warns about exactly this move. Every file the skill creates inherits the privilege and confidentiality status of the underlying investigation. That includes log entries, memo drafts, audience summaries and document notes. Distribution beyond the privilege circle can waive privilege over the entire investigation.

The skill gives three examples: forwarding to non-attorneys outside the investigation team, cc'ing HR without scoping, and handing files to the business side. The president's email asks for two of these. The skill's guidance is to store the files where privileged materials live, label them per the work-product header, and make every distribution decision deliberately.